Given the ID of one spend limit increase request, the Anthropic Go SDK fetches it from GET `/v1/organizations/spend_limit_increase_requests/{spend_limit_increase_request_id}` as a `*anthropic.SpendLimitIncreaseRequest`. No params value is passed, and the method is `client.Organization.SpendLimits.IncreaseRequests.Get`. To browse an organization's requests instead, GET `/v1/organizations/spend_limit_increase_requests` returns them in a `*pagination.PageCursor[anthropic.SpendLimitIncreaseRequest]`. That call does take a query value, and its method is `client.Organization.SpendLimits.IncreaseRequests.List`.

```go
// client is the SDK client, ctx is a context.Context, requestID is a string
one, err := client.Organization.SpendLimits.IncreaseRequests.Get(ctx, requestID)

var query anthropic.OrganizationSpendLimitIncreaseRequestListParams
page, err := client.Organization.SpendLimits.IncreaseRequests.List(ctx, query)
```